**The `active-speaker` event (Zoom Video SDK for Web)**

`active-speaker` provides active speaker detection in the Zoom Video SDK for Web. Its payload is an array sorted by volume, with the loudest entry first. The example handler in the Zoom plugin's event-handling guide first confirms `payload.length > 0`, then takes `payload[0]` and highlights the participant identified by that entry's `userId`.

```javascript
client.on('active-speaker', (payload) => {
  // Array sorted by volume (loudest first)
  if (payload.length > 0) {
    const activeSpeaker = payload[0];
    highlightActiveSpeaker(activeSpeaker.userId);
  }
});
```